# Practice problems: will this Claude request hit the prompt cache?

In each problem, an application calls the Claude Messages API, appends blocks every turn without editing earlier ones, and sets `cache_control` on the final block, which makes that block the breakpoint. Problems 1 to 3 involve no tool blocks. Recall the rule: the system checks up to 20 positions per breakpoint, starting with the breakpoint itself, then stops or resumes from the next explicit breakpoint.

**Problem 1.** An entry was written at block 10. The next request has 15 blocks. What gets processed fresh?

*Answer.* Block 15 has no entry, so the search moves back and matches at block 10. Only blocks 11 through 15 are processed fresh, and a new entry is written at block 15.

**Problem 2.** The latest entry is at block 15. The next request has 35 blocks and one breakpoint.

*Answer.* Miss. The 20 checks span blocks 35 down to 16, and the entry lies one position beyond. A second breakpoint on block 15 would open its own window and find the entry.

**Problem 3.** Same entry at block 15, but the request has 34 blocks.

*Answer.* Hit. The window runs from 34 to 15. A final-block breakpoint holds up while each turn adds fewer than 20 blocks, and this turn added 19.

**Problem 4.** On the Claude API, a turn adds 12 consecutive `tool_use` blocks followed by 12 consecutive `tool_result` blocks. How many positions do they use?

*Answer.* Two. Each unbroken run counts once, so these parallel calls alone don't move the prior entry out of the window.